Which address should go on the approved list for an agent running in the cloud? The developer of a crop-forecasting tool asks this, hoping the list will also make it safe to hand the agent a Claude API key.

There is nothing to add. IP allowlisting (beta) applies to the requests you send, not to the agents in Claude Managed Agents (beta). A session in a cloud environment has no address to list, and that holds even when a scheduled deployment starts the session. To restrict what the agent can reach, set the environment's `networking.type` to `limited` with only the hosts it needs.

The second hope is also misplaced. Do not count on the allowlist to contain an agent that holds a Claude API key or a Claude API access token. Keep both out of the agent's reach, and do not supply them even through a vault.